**Toolsets are configured per agent**

Agents in a Claude Managed Agents (beta) multiagent session share a container and filesystem, yet each thread takes its tools from its own agent's configuration. The built-in toolset, `agent_toolset_20260401`, is shaped by two keys. `default_config` is an object holding `enabled` and `permission_policy`, the latter for instance `{"type": "auto"}`. `configs` is a list of entries for individual tools, each of the form `{"name": ..., "enabled": True}`.

Consider a research pair defined with the Python SDK. The worker, "Web researcher" on `claude-haiku-5-5`, is created first, as a plain agent (`name`, `description`, `model`, `system`, `tools`), so that its ID exists when the lead is defined. The lead on `claude-opus-5-6` is the only one of the two with a `multiagent` block. Their toolsets are:

```python
worker_tools = [{
    "type": "agent_toolset_20260401",
    "default_config": {"enabled": False, "permission_policy": {"type": "auto"}},
    "configs": [{"name": n, "enabled": True}
                for n in ("read", "glob", "grep", "web_fetch", "web_search")],
}]

lead_tools = [{
    "type": "agent_toolset_20260401",
    "default_config": {"permission_policy": {"type": "auto"}},
    "configs": [{"name": n, "enabled": True} for n in ("web_fetch", "web_search")],
}]
```

In the first definition, `"enabled": False` turns the toolset off as a whole, and `configs` then acts as an allowlist. Exactly five tools remain: `read`, `glob` and `grep`, plus `web_fetch` and `web_search`. None of them modifies anything, which is what makes the worker read-only.

The second definition omits `enabled` from `default_config` and sets only the permission policy. Its two `configs` entries switch on the web tools, which the lead uses to verify sources itself instead of relying on the worker's reports alone.